A Claude Tag admin who wants repositories created later in a GitHub account to be available to Claude, without picking each new one, can grant the whole account at once. The grant takes in future repositories as well as current ones, always at the **Read and write** level, and needs a confirmation through **Connect all**. In the repository picker, this choice is labeled **Every repository in** the account.